**Surely unchanged bytes guarantee a cache hit on the Claude API? Our history is append-only, yet every request pays to write it all again.**

Unchanged bytes aren't a guarantee. Prompt caching has a 20-block lookback window, and a single turn that appends more than 20 positions pushes the previous cache entry out of it. Each request then rewrites the whole conversation, and `cache_creation_input_tokens` lands near the full conversation size even with byte-identical payloads.

Count positions carefully: parallel tool-call runs collapse to one position, since consecutive `tool_use` runs and `tool_result` runs each count once. Payload diffs and cache diagnostics show nothing for this cause, so you identify it from the shape of the turn. Turns this large are a case for explicit `cache_control` breakpoints, because automatic caching places only one.